**Reference files of the fhir-developer skill**

The fhir-developer skill in Anthropic's Claude for Healthcare plugin points to four reference files for detailed FHIR guidance. `references/resource-examples.md` has complete JSON resource structures. `references/smart-auth.md` covers SMART on FHIR authorization: OAuth flows, v1/v2 scope syntax, backend services and scope enforcement. `references/pagination.md` explains search result pagination, including the `_count` and `_offset` parameters and link relations. `references/bundles.md` deals with transaction vs batch semantics, atomicity and processing order.